# Review of a README draft for an MCP Apps project

The draft under review introduces MCP Apps, the official Model Context Protocol (MCP) extension for interactive user interfaces:

```markdown
## Background
MCP Apps is a continuation of MCP-UI.
Support for non-HTML hosts is in progress.
The app tools model is finished.

## Links
API docs: see the guides.
```

**"A continuation of MCP-UI."** This leaves out half of the origin. SEP-1865, the foundational proposal for MCP Apps, was proposed on 2025-11-21 and unified two approaches: MCP-UI and the OpenAI Apps SDK. Please name both and cite the SEP number.

**"Support for non-HTML hosts is in progress."** The status is overstated. The MCP Apps Working Group's charter (initial version 2026-05-21) lists the item on dynamic resource content and non-HTML hosts as Draft, with @liady and @idosal as champions.

**"The app tools model is finished."** The charter describes this as an experiment with the app tools interaction model, using the WebMCP approach. Its status is In Progress and its champion is @ochafik.

**"API docs: see the guides."** The API documentation has its own site, apps.extensions.modelcontextprotocol.io. The guides are listed separately as "MCP Apps overview" and "Build an MCP App".

A corrected version:

```markdown
## Background
SEP-1865 (proposed 2025-11-21) unified MCP-UI and the OpenAI Apps SDK approaches.
Working group charter (initial version 2026-05-21):
- Dynamic resource content and non-HTML hosts: Draft
- App tools experiment (WebMCP approach): In Progress

## Links
API docs: https://apps.extensions.modelcontextprotocol.io/
Guides: "MCP Apps overview", "Build an MCP App"
```